Two prompts of equal token length on Claude Haiku 4.5 will not necessarily have equal counts on Claude Haiku 5.5. What the text contains decides how much its count grows, so one prompt can rise by more and another by less. This content dependence is why the increase under the newer tokenizer of Claude Haiku 5.5 is given as approximately 30 percent, not as an exact value.